Cards, expenses, limits, expense policy and reimbursement payout dates account for six of the ten tools in a Claude marketplace integration built for automating a company's finances. Three share the `list_my_` prefix: `list_my_cards`, `list_my_expenses` and `list_my_limits`. The remaining three are `get_card_by_id`, `get_expense_policy` and `get_reimbursement_payout_date`. All six belong to the Brex integration, which connects Brex to Claude.